Logs from a used-car marketplace show a tidy staircase: each vehicle-history lookup begins only after the previous one ends, even though three subagents asked for them at nearly the same moment. The Python service answers these lookups through the session tool runner in the Claude Managed Agents SDK, the helper that executes custom tools (functions your own application runs) and also serves subagents.

The staircase is the runner's normal behavior, since it runs calls one at a time. When a session uses async tools or subagents, raising `max_concurrent_calls` lets several calls run together. The condition is that the tools can overlap. Independent history lookups can, so the developer raises the value. A tool that breaks when two copies run at once is a reason to leave it alone. The runner exists in Python, TypeScript and Go.